**From invalidated level to likely tool**

Knowing which prompt cache level was affected narrows down the Claude API tool behind it. The cache has three levels in sequence: tools, system and messages. An effect on the messages cache in a conversation involving screenshots points toward computer use or browser use, where screenshot presence matters. Invalidation of system and messages together points toward web search or web fetch having been enabled or disabled. Other changes can produce these patterns too: changing `tool_choice` invalidates messages, and toggling citations invalidates system and messages.